**A cleanup step that costs the credit**

Code that trims old reasoning from the history before resending a refused request will fail the match if that retry carries a fallback credit token. Such a retry needs those blocks exactly as they were. Trimming is allowed when no token is sent, although it's better to leave the content in whenever the new model can read it, as some models can for Claude Haiku 5.5. Server-side and client-side fallback need no such decision, because they manage earlier `thinking` and `redacted_thinking` blocks themselves.